**Dispatch and computer use compared**

Anthropic released two related features a week apart. Dispatch came first, in Claude Cowork, and it was also available in Claude Code by the time computer use was announced for both products.

| | Dispatch | Computer use |
|---|---|---|
| Purpose | It held one continuous conversation with Claude from phone or desktop. | It lets Claude complete tasks by operating the user's computer. |
| Way of working | The user assigned a task on the phone and opened the finished work on the computer. | Claude points, clicks, and navigates the screen when it lacks access to the tools it needs. |
| Anthropic's examples | Claude could check emails automatically every morning, pull metrics every week, or spin up a Claude Cowork or Claude Code session for a report or a pull request. | Claude can open files, use the browser, and run dev tools automatically, with no setup required. |
| Status | It is retired in Claude Cowork, according to an update of December 11, 2026. | It is in research preview for Claude Pro, Max, and Ultra subscribers, and in beta in Claude Code on Team and Enterprise plans. |

Dispatch concerned where a user could reach Claude and hand over work, while computer use concerns how Claude carries the work out on the machine. Anthropic said the two worked especially well together. In retiring Dispatch in Claude Cowork, the company noted that Claude Cowork can now run in the cloud, so a user can start and check on tasks from web, desktop, or mobile.